**Am I right that the core problem Asana set out to solve is coordination between teams?**

Yes. According to Anthropic's customer story on Asana, the company found that the biggest challenge for teams, in a world of disconnected teams and tools, was coordination of work: answering questions like who is doing what by when, and why. Asana's work management platform responds by linking the levels of an organization's work. Teams can connect the goals set at the top of the organization to the strategic portfolios put in place to achieve them, and from there to the cross-functional projects and individual tasks that support those strategies.